**Pages that still appear after being excluded**

A travel-planning agent is configured to omit raw page content from its responses, but a test finds a complete hotel page in one of them. The developer suspects the setting was ignored and considers stripping the leftovers before the next request.

The setting is working. On the Claude API's web fetch tool (`web_fetch_20260318` or later), `"response_inclusion": "excluded"` drops only results consumed by a code execution call that completed in the same response. Two kinds of results always come back whole:

* results of direct calls, where Claude called `web_fetch` itself and not from code
* results from code execution calls that paused before completing

The API returns these in full so that the application can send them back in the next request. The agent's parser should therefore expect fetch blocks even with `"excluded"`, and pass them along in the follow-up request.